A manual Claude API loop that uses Skills has two things to send about its code execution container on later requests: which container to continue in, and the Skills list. Both travel in one object, in place of the bare ID. The most recent `container.id` goes under `id`, and the Skills go under `skills`, giving this shape for the `container` parameter in Python:

```python
container={"id": <id>, "skills": [...]}
```